**Getting the quote, title and source behind Claude's answer**

An app that wants the passage Claude relied on can read it from the citation in the Claude API response. The quote is in `cited_text`, the document's name is in `title`, and its origin, such as a web address, is in `source`. A few further fields show where the quote sits in the search results that were sent. Citations with this shape come from documents passed as `search_result` blocks with citations enabled, and they are marked as follows (Python):

```python
"type": "search_result_location"
```